**Q: We have about forty Claude Managed Agents sessions open right now. If I change the agent's tools today, will those conversations switch over halfway through?**

They won't. In Managed Agents (beta), you apply the change with `agents.update()`. When the update changes the agent, the platform creates a new version of it under the same agent ID. Each of your forty sessions keeps the version it started with, so their tools stay as they are.

The new version applies to sessions created afterwards, as long as they don't pin a version, meaning they don't name a specific one. Because the ID doesn't change, you don't need a second agent to roll out the edit.